`restricted` is the `enforcement_status` that a Claude Platform user profile has when one or more enforcement actions are open and no ban is among them. A restriction limits how Anthropic serves the end customer until it ends, so some of their requests might still go through. One that has an end date might cover only some models, and you don't need to stop serving the customer over it. The enforcement fields don't always report actions on Claude Platform on AWS.